"Where do I get those `apikey_` and `wrkspc_` strings?" asks a junior developer at a bike-rental company, who knows the support bot's key and workspace only by their nicknames and wants a usage report limited to them.

The filters on `/v1/organizations/usage_report/messages`, the usage endpoint of the legacy Usage and Cost API, take IDs that are looked up elsewhere on Claude Platform. The List API Keys endpoint returns the organization's API key IDs. Workspace IDs have two routes: the List Workspaces endpoint, or the Claude Console, where they can be found without any code.

The IDs then go into the query string:

```text
api_key_ids[]=apikey_01Rj2N8SVvo6BePZj99NhmiT&workspace_ids[]=wrkspc_01JwQvzr7rXLA5AGx3HKfFUJ
```

The usage report is available to Claude Console organizations with an Admin API key or another Admin API credential. For new integrations, Anthropic points to the Usage and Cost Analytics API, currently in beta.